A hand-entered estimate in the claude-for-manufacturing plugin has no new Fusion document and no generation time, so its `document_ref` and `generated_at` are null and its `cad_backend` is `none`. A `customer_step` estimate whose STEP was read as text without CAD also gets `none`; the other allowed value is `fusion`. Bounding box and volume read back from a model, plus the hand calculation checked against them, go with their units into the nullable `model_checks`. These fields belong to the geometry estimate's model section, where `origin`, `cad_backend` and `document_integrity` are required.